**Claude keeps crashing** is a screen that Claude Desktop on third-party (3P) can show on macOS when a new version is installed while the app is still open. The correct response is to click **Restart Claude**, not **Reload**. After the restart, the app reopens on the new version. The screen also suggests a reinstall and a **Disable Hardware Acceleration** step, but both should wait until the screen has come back after a restart.